To confirm that the local Microsoft 365 connector in Claude Desktop on 3P gave up on the OS identity broker and switched to browser sign-in, check the connector's log file. A switch of that kind is recorded there as a `local_auth_broker_fallback` event. Canceling the broker's dialog is treated differently: that action by a user does not trigger the move to the browser.